**GCE plugin for Claude: can it actually change VMs, or just look at them?**

It can change them. The Google Compute Engine MCP server listed on the Claude marketplace includes five instance lifecycle tools and one tool for setting an instance's machine type:

```
create_instance
delete_instance
start_instance
stop_instance
reset_instance
set_instance_machine_type
```

The first five cover creating, deleting, starting, stopping and resetting a Compute Engine instance. The sixth, `set_instance_machine_type`, sets the machine type of an instance. These sit next to the server's `get_` and `list_` tools, such as `get_instance_basic_info` and `list_instances`.